"Where do I return 'still running' from my tool function?" asks a developer whose genealogy app searches parish archives for several minutes per query. Her agent on `claude-sonnet-5` uses the Python SDK's tool runner.

There is no such place. She wants async tools on the Messages API, where a slow call gets a running result first:

```json
{ "type": "tool_result", "tool_use_id": "toolu_01", "content": "Search started.", "status": "running" }
```

A tool function can't return a running result. The tool runner also doesn't know the wait tool, which Claude calls when it has nothing else to do or say until a result arrives. The runner answers that call with its unknown-tool error, such as `Error: Tool 'wait' not found`.

She has to write the tool loop herself and call the Messages API directly. Python's `@beta_async_tool` and `AsyncAnthropic` concern async functions in code and are unrelated to this feature.